A lab assistant reruns a LlamaIndex example that asks Claude to describe a dense research diagram. Comparing with the published output, she sees that it stops partway through a sentence and suspects that the page was copied incompletely.

The published run does end that way. In the Claude Cookbook "Multi-modal" notebook of March 8, 2024, LlamaIndex's image-understanding class was created in Python like this:

```python
anthropic_mm_llm = AnthropicMultiModal(max_tokens=300)
```

Given `prometheus_paper_card.png` and the prompt "Describe the images as an alternative text", it returned the diagram's title and five numbered parts: Contributions, Feedback Collection, Results, Insights and Technical Bits. It then began a new paragraph and ended mid-sentence with the words "The diagram uses". The notebook does not name the model used in that run. The assistant should read the last line of her own `max_tokens=300` descriptions before reusing them.